**We just moved to the Claude apps gateway and I work in a huge monorepo. Do I lose the million-token context in Claude Code?**

No, the 1M token context window is available through the Claude apps gateway, the self-hosted service that routes Claude Code to your organization's model provider. These models run with the 1M window by default on gateway sessions:

- Fable models
- Sonnet 5 and later
- Haiku 5.5
- Opus 4.7 and later

One version condition applies. For the Fable models and for Opus 4.7 and later, the 1M default requires Claude Code v2.1.287 or later on the developer machine. If you use one of those models, check the Claude Code version installed where you work.